Daffy MCP, the Claude marketplace plugin that lets members of the donor-advised fund Daffy check their fund, donations and charities from within Claude, provides eight tools. Its marketplace listing gives their names in alphabetical order, beginning with `cancel_donation` and ending with `search_charities`:

```
cancel_donation
get_charity
get_fund_balance
get_portfolio
get_statement_csv
list_contributions
list_donations
search_charities
```